`thresholds.md`, the cutoff file of the business-pulse skill in Anthropic's Small Business plugin, advises revisiting its thresholds after 4 weeks of use. It describes the defaults as conservative starting points, under which a healthy business will feel like it is always green. The owner should tighten them so the colors reflect where he or she actually wants to act.